The coordinator's `system` prompt in Claude Managed Agents (beta) can name the point at which to stop spawning individual subagents and start a workflow run, which handles work with many pieces better than a roster does. An engineering lead that normally briefs three Concurrency reviewers can be told to switch once a change outgrows them. In its `multiagent_20261001` config, the reviewer is listed under `workflows` in `predefined_agents`. The prompt includes this sentence:

```text
When the change touches more files than three reviewers can cover, start a workflow run that gives each file to a Concurrency reviewer instead.
```